**Does `read_network` equal a full traffic history?**

*I've been assuming `read_network` and `read_console` give Claude the complete record for a tab. Before I build debugging features on that, am I right?*

They give a narrower view. Both are members of Claude's browser use tool (`browser_toolset_20260801`), and both depend on the browser automation that your application runs. Two limits follow.

The first is timing: they report only from the moment your automation attached to the tab. A request or console message from before that point isn't available to them.

The second is capability: they report only what your automation can capture. If it can't observe a given entry, the result won't contain it.

An empty result therefore doesn't prove that a page logged no errors or made no requests.